**Q: We keep our plugin marketplace in a private GitLab repo. Can I add it myself in claude.ai, the way I did in Claude Code?**

No. For a marketplace that you add yourself for claude.ai chat and Cowork, GitLab and Bitbucket repositories are supported only when they are public. The other supported hosts are GitHub and GitHub Enterprise repositories.

Claude Code is broader, which is why it worked there: it accepts any Git repository, GitHub shorthand, a URL, or a local path as a marketplace source.

These host rules cover only marketplaces you add on your own. Repositories that your organization syncs in order to distribute plugins follow different rules.